The SKILL.md file of sox-testing, a skill in Anthropic's Finance & Accounting plugin, gives its usage as follows:

```
/sox <control-area> <period>
```

The first argument names the control area to test and the second is the testing period. Periods are written in forms such as `2024-Q4`, `2024` or `2024-H2`. The file's front matter carries the argument hint `<control area> [period]`.